**ID fields of `claude_code_runner_pool_session_queue_updated`**

The `claude_code_runner_pool_session_queue_updated` activity in the Compliance API feed (`GET /v1/compliance/activities`) records an admin's change to a session's queue position in a self-hosted Claude Code runner pool. Its `session_id` names the session whose queue state changed. The optional `runner_pool_id` names the pool when that is known. The optional `excluded_runner_id` applies when `action` is `"requeued"` and gives the runner the session was moved off. Selected fields of a requeue record:

```json
{
  "type": "claude_code_runner_pool_session_queue_updated",
  "action": "requeued",
  "session_id": "cse_01HX...",
  "runner_pool_id": "ccpool_01HX...",
  "excluded_runner_id": "ccrunner_01HX..."
}
```